Tomás coordinates volunteers for a food bank. He can explain in a few sentences what he would like automated, but he has no idea which building blocks to choose on an automation platform or how to wire them together.

On n8n, the AI Workflow Builder addresses this gap. It is a chat-based workflow creator and debugger powered by Claude. An n8n workflow is made of nodes, which have to be found, connected in a specific order and configured with the right parameters. According to the Claude customer case study on n8n, building one used to require understanding node types, connection logic and configuration options. With the builder, Tomás would describe in the chat what he wants to automate, and Claude would figure out which pieces to assemble and how. The same chat serves for debugging when a workflow breaks.